Tidying up configuration, a reviewer at a karaoke-booking app suggests dropping the `permission_policy` entry from an agent file for Claude Managed Agents. The preview looks harmless, so the cleanup seems safe to merge.

The preview hides two problems. When a nested key like this is deleted from a file, `ant apply` (the `ant` CLI's sync command, 2.18.0 or later) can report no change and keep the old value on the live agent, leaving file and resource out of step. Later, any other update to that resource, such as a reworded system prompt, can reset the key to its default without showing the reset in the plan. The agent's tool-approval behavior could then shift during an unrelated edit.

The team keeps the key and spells out the value it wants, even a default one:

```yaml
default_config: {permission_policy: {type: auto}}
```